Share price and peer comparison fill the last four figures of this earnings preview. One chart plots a year of the stock price with earnings dates, another indexes one-year performance against competitors to 100, and a third compares LTM P/E with competitors. A table then gives each company's ticker, name, market cap in $B, LTM P/E, NTM P/E, YTD % and 1-Yr %, marking the company under review with `class="highlight-row"`. All four draw on S&P Capital IQ and are numbered Figures 5-8 in the S&P Global earnings-preview-beta report template.